**Q: Half our incidents never trip a monitor. Someone just posts in a chat channel late at night asking for an urgent fix. Can Claude pick those up?**

Yes, through Claude Tag, which is in public beta and currently available in Slack. Claude Tag makes Claude a member of workplace channels, such as an incident channel, under its own identity. A 10 p.m. Slack message asking for an urgent fix can then be actioned immediately, because each new incident gets a first responder.

The AI-native SDLC playbook treats this as another entry into Stage 6 (Maintain), alongside control-band breaches, tickets and schedules. The response itself becomes part of the loop and serves as memory for future incidents. If your team works in Microsoft Teams, note that Slack is where the beta is currently available.